**Q:** Fresh project, Anthropic Rust SDK. One-liner to set up dependencies for struct-based tools and typed JSON replies?

**A:** Run this:

```bash
cargo add anthropic schemars serde --features anthropic/schemars,serde/derive
```

It adds three crates, `anthropic`, `schemars` and `serde`, and switches on two Cargo features. `anthropic/schemars` enables the SDK's own `schemars` feature, which `parse()` uses for structured outputs (replies from Claude as JSON that matches your type). `serde/derive` enables serde's `derive` feature. The same command serves both cases: tools whose input is a Rust type, and structured outputs. In each, your struct carries this line:

```rust
#[derive(serde::Deserialize, schemars::JsonSchema)]
```

The SDK is async, so also add the Tokio runtime with `cargo add tokio --features macros,rt-multi-thread`. It's a beta library that needs Rust 1.94.1 or later.